The `anthropic_skill` data source, part of the public beta Anthropic Terraform provider, exposes six read-only attributes: `created_at`, `display_name`, `id`, `latest_version_id`, `source` and `updated_at`. They give the skill's creation time, its human-readable label, its unique identifier, the ID of its newest Skill Version, where it comes from, and the time of its last update.

```hcl
output "skill_label" {
  value = data.anthropic_skill.example.display_name
}
```